**Q: I read that profiles from `ant auth login` lose to my claude.ai login in Claude Code. So setting `ANTHROPIC_PROFILE` to one shouldn't change anything?**

It does change things. Once you name a profile in the `ANTHROPIC_PROFILE` environment variable, Claude Code ranks it above a claude.ai login, and the auth mode makes no difference. A `user_oauth` profile, the kind `ant auth login` writes, wins just as an `oidc_federation` profile for Workload Identity Federation does. What you read applies to a `user_oauth` profile that is only the active profile and isn't named in the variable.

Two caveats apply. A Claude Console API key saved by `/login` still outranks the named profile, and profiles aren't read in bare mode, Claude Desktop or cloud sessions.